**I'm a researcher who sits through dense meetings all week. What would Otter do for one person like me?**

Anthropic's case study on Otter, the AI Meeting Assistant, names researchers along with product managers and consultants as individual users who benefit. It says they can surface insights from information-dense meetings through natural language queries, meaning questions asked in ordinary words, and that Otter saves them significant time on information retrieval and meeting follow-up. Richard Tasker, Director of Product Management at Otter, put it this way: "Having meetings summarized and actions identified removes that legwork. You don't have to have that next meeting to recap what you discussed last time."